**What to run in Claude Code after hitting a limit**

After reaching a limit in Claude Code, you can set up usage credits in your billing settings, or ask an admin for them. Members of Team and Enterprise plans who lack billing access send the request to their admin straight from the CLI rather than being taken to the billing page. If no browser is available, as over SSH, Claude Code v2.1.205 and later print the page's URL. The command is `/usage-credits`; its former name was `/extra-usage`.

```
/usage-credits
```